**Tuning agent behavior on Claude Fable 5.2**

*I'm tempted to paste every recommended prompt addition for Claude Fable 5.2 into my system prompt at once. Any reason not to?*

Observe first, then change one thing at a time. After setting `effort` and reviewing carried-over prompts, run your longest agentic tasks on Claude Fable 5.2 and note where the model:

- stops early
- asks for approvals it doesn't need
- goes quiet
- delegates more than the task needs
- adds to existing code where you wanted it restructured

Next, add the prompt text or follow the advice for each behavior you observed. Apply them individually, and measure both the effect and the token cost on your own tasks. Make system prompt edits in new conversations only, since a resumed conversation with a changed `system` can fail the prefix check and return a 400 error.